A 10 means a perfect answer, and anything below it signals that the response could be better; a 4, for instance, marks an answer that needs improvement, and a 9 marks a very good one. These numbers come from a 1-to-10 scale applied to each of Claude's responses one at a time. That scale is the typical scoring range of the grader, the component of a prompt evaluation workflow that rates response quality.